**Decision guide: Docker, Modal or Kubernetes for a Claude Agent SDK agent**

The Claude Cookbook notebook "Hosting your agent" deploys one Python research agent, built with the Claude Agent SDK, on three tiers. The container image and HTTP interface stay the same, so the choice depends on who calls the agent and how much you want to operate.

**Choose Docker (tier 1)** for the dev loop, internal tools, single-tenant apps, and cron or batch jobs. You run one Docker host. Compose restarts the container, and a bind mount keeps `/data`, the directory where sessions persist. This holds while nobody outside your network calls the agent and a manual restart is tolerable. Leave it when someone outside that machine needs a URL, or when restarting by hand is no longer acceptable.

**Choose Modal (tier 2)** when you want a callable endpoint today, traffic is bursty or zero most of the time, and a per-deploy bearer token is enough authentication. The image sits behind a public HTTPS URL with scale-to-zero and remote builds, and you operate nothing. Leave it when you need real multi-tenant isolation or network-level egress control, or when your platform team requires workloads on their cluster.

**Choose Kubernetes (tier 3)** for multi-tenant production, for regulated environments, or when you already run Kubernetes and want agents under the same operational model as everything else. It provides one pod per session, an authenticating gateway with tenant-scoped sessions, egress lockdown and a warm standby pool. In exchange, the cluster, the gateway and Redis are yours to operate.

The ladder ends at Kubernetes. Further work there means tuning autoscaling, multi-region routing and durable session stores, not migrating to another host.